**Planting a bug to check the detector**

A passing test means little until a known fault has tripped it. For Claude's preserved thinking, plant that fault yourself: run a session via your application's code on a supporting model like `claude-haiku-5-5`, and introduce a `system` prompt only on request three. The thinking blocks that sit after this change should then be named in the response's `input_transformations` array. To get that list, every request in the session needs the `thinking-binding-controls-2026-08-01` beta header and `thinking.block_binding.prefix_mismatch_behavior` set to `"drop_block"`.